Someone who needs to manage custom roles in a Claude Enterprise organization must be an Owner, be a Primary Owner, or hold a custom role with Identity & Access set to "Can manage." That last route lets a member who isn't an Owner do the job. Custom roles, which decide the features members can reach, are an Enterprise plan feature, and the place to manage them is Organization settings > Roles.